**Q: Which part of the response tells me what each model consumed after a refused Claude API request was retried on another model?**

Read `usage.iterations`. With server-side fallback, the beta feature (header `server-side-fallback-2026-07-01`) that retries a refused request on another model and returns one response, that array is the record of every attempt, and each entry names the model that ran it along with its token counts.

The top-level `usage` object is narrower. Its counts describe only the attempt that produced the message you received, and they never add tokens from different models together. If `claude-fable-5` declines and a fallback model answers, top-level `input_tokens` and `output_tokens` belong to the fallback model alone, while the attempt by `claude-fable-5` appears only under `iterations`.